**Changing output settings for one turn**

To adjust an output setting like `effort` per turn in the beta Messages API, add a `role: "system"` message to `messages` and put the setting in that message's `output_config` object. This route does not work for `format`, which can be set only at the top level of the request. A system message must contribute something: with no content and no `output_config` fields it is rejected. The message below passes, because an empty object is fine alongside content.

```json
{"role": "system", "content": "Cite line numbers.", "output_config": {}}
```